For a wedding-planning app, one developer wrote four system prompts: use tools freely, always use some tool, always check venue dates, never touch tools. The Claude API has a setting for these cases, `tool_choice`:

| Value | Effect |
| --- | --- |
| `{"type": "auto"}` | Claude decides whether to use tools (the default) |
| `{"type": "any"}` | At least one tool must be used |
| `{"type": "tool", "name": "check_venue_dates"}` | The named tool must be used |
| `{"type": "none"}` | Claude cannot use tools |

The model determines which rows are usable. `any` and `tool` return a 400 on Claude Fable 5.1 and 5.2, Claude Mythos 5.1 and 5.2, Claude Opus 5.5 and 5.6, and Claude Sonnet 5.5 and 5.6. There, the venue step uses `auto`, names the tool in the prompt, and retries if no call was made.